An investor who follows Asian software startups wants to know whether lawyers in South Korea actually took up an AI assistant, or whether such tools stayed a curiosity for a few early adopters.

One data point comes from Anthropic's case study on Law&Company, the company behind SuperLawyer, a legal assistant powered by Claude. According to the case study, SuperLawyer attracted 6,000 users within 180 days, which it puts at 20% of South Korea's practicing lawyers. In other words, roughly one lawyer in five in active practice had signed on in about six months. When the investor cites the figure, it should come with its time window, 180 days, and its origin, a customer story that Anthropic published about Law&Company's use of the Claude Platform.